**Q: Got "This call was not run" in Claude Code after a restart, on a command I'd already okayed. What do I do now?**

Let Claude continue. The message means that Claude Code couldn't confirm the shell was back in the directory where you approved the command, so it didn't run the call. Claude receives the error as the command's result, including the shell's current directory and these instructions:

```text
If the command still makes sense, cd to the directory it was meant for and make the call again; it may need approval again.
```

Your part is small. The repeated call may trigger a new approval prompt even though you approved the command before the restart. If Claude Code asks you to approve it again, answer the prompt.